A security lead at a software company has to tell her managers each month how exposed their applications are. The data sits in StackHawk, and she would like an AI agent to pull it and lay it out for her, so that she does not have to assemble the report by hand.

StackHawk API, a plugin listed in the Claude marketplace, is built for this kind of work. It queries the StackHawk platform API for three purposes: security posture reporting, findings analysis, and app management. Her monthly report falls under the first. According to its listing, the plugin guides agents through three stages: authentication, data retrieval, and result presentation. Those stages cover getting access to the platform, fetching the data, and showing what came back. She can get the plugin through the "Add to Claude" link on its marketplace page.